Restarting an interrupted test run should finish the missing work, but for a podcast show-notes generator on the Claude API it finishes nothing. The script had written a placeholder row with a zero for every attempt that hung, and on restart it treats those rows as done.

In an eval harness, the code around the model call, `results.jsonl` holds only attempts that produced a scorable output. A placeholder there occupies the `(case, rep)` slot, meaning one repetition of one test case. It also blocks resume and scores plumbing as a model failure. Attempts with no scorable output belong in a sidecar file, `errors.jsonl`, each labelled with a failure class: harness/serving error, timeout, or served-model mismatch, where the model that answered was not the one requested. With the hung attempts logged there as timeouts, their slots stay open for the restarted run.